`display_name` is an optional field when creating a custom Agent Skill through the Claude API. If it is left out, its value derives from the `name` in the frontmatter of the Skill's `SKILL.md` file. A value set explicitly may run to 255 characters, and it does not have to be unique within the workspace.